A systems administrator at a retail chain builds a dashboard that labels each design project "open to everyone here" or "invite only". A designer objects that her project shows as open while colleagues cannot get in.

Both can be right. The dashboard reads `new_scope` from `design_project_sharing_updated` activities in the Compliance API (`GET /v1/compliance/activities`). For a Claude Design project link, "invited" means only the owner and individually invited members. "org" means anyone in the project's organization, where the organization's own sharing settings allow org-wide visibility. The field records only the project's stored setting. Organization-level settings can further restrict who the link actually admits, and changes to those settings are not project events.

He should label the column as the stored setting rather than actual reach. The dashboard also needs to accept a third value: projects created before link sharing was restricted may report a legacy "public".